**Who divides the work, and who puts it back together?**

An analyst at a market research company has a large stack of interview transcripts and needs one combined summary. He wonders whether his team has to write the code that hands transcripts to different agents and then stitches the answers together.

With dynamic workflows in Claude Managed Agents, announced in beta on October 9, 2026, the agent writes that program itself. A dynamic workflow is a way for an agent to take on work with many pieces. The program that the agent writes does two things in order: it sends many agents out in phases, and it then merges what they bring back. For the analyst, the transcripts are the pieces, and the merged result is the output he is after. His team's part is to turn workflows on in the agent's `multiagent` field and to say in the system prompt when a run should start.